When Claude Code plugin commands fail with `Failed to load marketplace configuration` or `Marketplace configuration file is corrupted`, there are two ways out. The first is to open `~/.claude/plugins/known_marketplaces.json`, the marketplace registry, and mend the JSON or the entries flagged as breaking the schema. The second, for a file beyond repair, is to start over by removing it or reducing it to this content:

```json
{}
```

After a reset, restore each marketplace with `claude plugin marketplace add <source>`.